Port 4000 is the server setting in the Zoom plugin's use case for an LLM-powered Team Chat bot, written as `PORT=4000`. The bot also needs a key for the language model that it calls on incoming chat messages. That key goes in `ANTHROPIC_API_KEY`, or in `OPENAI_API_KEY` as the alternative. The use case, in the anthropics/knowledge-work-plugins repository on GitHub, reads the Anthropic variable when it creates its client:

```javascript
const Anthropic = require('@anthropic-ai/sdk');
const anthropic = new Anthropic({ apiKey: process.env.ANTHROPIC_API_KEY });
```